Double the token price turned into only about 7% more per solved task in Anthropic's runs on one coding subset. There, a higher-tier Claude model set to `low` effort equaled the results of the model one tier down, which ran at default effort and charged half as much per token. A rate card cannot forecast an outcome like this. Claude API candidates, including a larger model with effort turned down, are therefore ranked by running them on the application's own traffic and computing cost per completed task.